Priya builds an MCP (Model Context Protocol) client for an engineering team. It talks to a wiki server, a code server and a shared-drive server, and she has written a separate adapter for browsing and editing content on each one. She wants to know whether anyone is working on a common approach.

The MCP Filesystems Working Group is the group to follow. Its mission is to align MCP Resources, the primitive that addresses content by URI, with general filesystem semantics. The intended result is one interface through which clients efficiently discover, retrieve and modify filesystem-shaped resources across sources.

This is planned work, so Priya cannot drop her adapters on the strength of it. According to its charter, the group will determine which filesystem semantics fit MCP and then produce one or more Extensions Track SEPs (MCP proposals) that apply those semantics consistently to Resources.